Before writing a plain loop over Claude Managed Agents session events in Java, check which `anthropic-java` version the build pulls in. Reading the SSE stream returned by `client.beta().sessions().events().streamStreaming(session.id())` with `for (var event : stream)` depends on the SDK release, and the requirement is 3.3.0 or newer. A Maven dependency such as this one, at 3.24.0, satisfies it:

```xml
<dependency>
    <groupId>com.anthropic</groupId>
    <artifactId>anthropic-java</artifactId>
    <version>3.24.0</version>
</dependency>
```